A small nonprofit's web team has no pager at all, only Slack. Their volunteer technical lead wants to know what Claude does when it finds something urgent. Anthropic's On-Call Kit addresses this with fallback alerting in `ONCALL.md`, which applies when a page-severity finding cannot page, either because no pager is bound or because the page call fails.

There are three options: Claude @-mentions the escalation group in the channel, posts to an always-watched channel, or holds the finding for the morning log. The team picks one in the setup Interview, and it is never improvised mid-incident. The lead should read the warning before choosing. Slack @-mentions don't penetrate Do-Not-Disturb, so the template rates an @-mention fallback as business-hours-grade coverage and records it as a known limitation that the team accepted.